Each maintenance action on an Agent Skill for Claude answers a particular evaluation signal. Revising the description or instructions is the response when the Skill activates on the right queries less reliably, which is declining trigger accuracy. Merging overlapping Skills or tightening descriptions addresses coexistence conflicts between Skills. Rewriting instructions or inserting validation steps addresses output quality that stays low. Deprecation is the remedy for a Skill that keeps failing through successive updates.